**The `tools` array of an `mcp_toolset`**

Inside an `mcp_toolset` (the Claude beta Messages API object that configures one MCP server's tools), the optional `tools` array pins the server's tool listing. With the array present, the MCP server is not asked for its tools before sampling. The toolset then consists of exactly the listed entries, with `default_config` and `configs` applied to them. The contents are copied from the `mcp_tool_listing` block of an earlier response.

```json
{
  "type": "mcp_toolset",
  "mcp_server_name": "inventory",
  "tools": [{"name": "lookup_item", "input_schema": {"type": "object"}}]
}
```